**Q: If one button in my mockup is slightly out of place, do I have to describe the fix to Claude in words, or can I move it myself?**

You can move it yourself. Claude Design's new editor gives direct, fine-grained control over every element of a design, and its layout controls let you drag, resize, and align elements. Anthropic introduced the editor in its article "Claude Design now stays on brand for daily work," which lists editing directly on the canvas among the main changes. Anthropic also said that hundreds of stability fixes make the editor hold up under real use.